To confirm that the connection to ActVox is working and to see what a shared workspace contains, a user of the ActVox plugin for Claude has a dedicated slash command. Pages, tasks and comments all stay unchanged when it runs. The command that performs this connection check and workspace overview is /actvox-status.